A hotel group's operations engineer has given a booking agent access to a reservations server. Most of its tools should follow the general rule, but she wants the refund tool switched off and the availability lookup to run under a different approval rule.

The `anthropic_beta_agent` resource in the Anthropic Terraform provider handles such exceptions with `configs`, a list inside `tools.mcp_toolset`, the entry that configures the tools of one MCP server. Each item requires `name`, the name of the MCP tool to configure, 1-128 characters long. An item may also set `enabled`, a Boolean, and `permission_policy`. Either one overrides the toolset's `default_config` setting for that tool.

```terraform
tools = [{
  mcp_toolset = {
    mcp_server_name = "reservations"
    configs = [
      { name = "issue_refund", enabled = false },
      { name = "check_availability", permission_policy = { always_allow = {} } },
    ]
  }
}]
```

The tool names above come from her own server.